Before a pipeline can apply organization-level Terraform changes on the Claude API, someone has to visit the Claude Console. The pipeline's credential depends on a federation rule that can be created nowhere else. That rule points at a service account holding `admin` as its `organization_role`, and its scope is `org:admin`. With it in place, the beta `anthropics/anthropic` provider has the organization-level credential that resources like service accounts and workspace members need.